**Manual** and **Accept edits** permission modes don't always make Claude ask first in a Claude Desktop on third-party (3P) project chat. In version 20.12914.0 or later, during an automatic turn (one the app starts when a thread ends or a reminder comes due), Claude starts threads and steers existing ones without asking in these modes, unless `autoModeEnabled` is `false`. In 20.24353.0 or later, Claude steers existing threads unasked even when the key is `false`, from the project chat or from another thread. One thread's report can thus set another working with nobody asked.